**Q: I believe `rtms_app` in a Zoom API path refers to Real-Time Media Streams, and that the status call sits under `live_meetings`. Can you confirm?**

Both points are correct. RTMS stands for Real-Time Media Streams, and the Zoom Meetings API updates a participant's RTMS app status with a `PATCH` request under the `/live_meetings/{meetingId}` prefix:

```
PATCH https://api.zoom.us/v2/live_meetings/{meetingId}/rtms_app/status
```

Its operation ID, the name Zoom's OpenAPI document gives the call, is `meetingRTMSStatusUpdate`. In the Meetings reference of the partner-built Zoom plugin for Claude (anthropics/knowledge-work-plugins), it appears under the Meetings tag rather than In-Meeting Features, where the `/live_meetings` calls for chat messages and in-meeting controls are listed. Because scope names are defined per operation, the plugin's reference directs you to the Zoom API Hub operation page for the exact scopes.